`user_profile_id` and the project ID together tie a Claude request on Amazon Bedrock to one end customer under Enterprise Frontier Safeguards (EFS). Their placement depends on the API being called, and the streaming version of each API follows the same row.

| API | Project ID | `user_profile_id` |
| --- | --- | --- |
| Messages | `anthropic-workspace-id` header | Body |
| `InvokeModel` | `X-Amzn-Bedrock-ProjectIdentifier` header | Body |
| `Converse` | `projectIdentifier` in the body | `additionalModelRequestFields` |

`Converse` is the only one of the three that takes the project ID in the body instead of a header.